**Q: I keep getting prompt cache misses in Claude Code. Can my status line tell me when the latest one happened and why?**

Three fields in the `prompt_cache` object cover this. `last_miss_at` is the time of the last miss in epoch seconds, and it stays `null` while the session has had none. `last_miss_cause` reports what Claude Code identified as the likely cause of that miss. `miss_causes` counts the session's diagnosed misses per cause, keyed by the same names, for example `{"tools_changed": 2}`.

Check your version: the `prompt_cache` object needs Claude Code v2.1.251 or later, while `last_miss_cause` and `miss_causes` need v2.1.260 or later.